**Members reach our MCP tunnel from more than one Claude product. Is there a single answer for whose key encrypts the requests and responses?**

Answer it product by product. MCP requests and responses sent through a Claude Enterprise MCP tunnel follow the key coverage of whichever Claude product sends them. To know whether your customer-managed encryption key applies to a given call, look up the coverage for the product that made it.

The tunnel's own data has fixed rules. With customer-managed encryption keys, your key encrypts the tunnel names and certificate authority (CA) certificates that you add while the key is active. Anthropic's key encrypts token names, certificate fingerprints, and connector URLs. Those rules don't decide the coverage of the requests and responses.